**Adding a live draft pane for a writing subagent**

An app built on Claude Managed Agents (beta) already previews text over its session-level connection and now wants a pane showing a writing subagent's draft as it forms. The existing connection can't feed that pane, since child-thread previews never appear there. The app opens a second connection to the subagent's own thread stream and supplies the parameter it already uses for previews, `event_deltas[]`.